**What do `match_subject_prefix` and `workspace_id_required` mean? A colleague pasted them from the Claude Console while debugging Workload Identity Federation.**

Those are deny reasons from the authentication history, found at `https://platform.claude.com/keys/workload-identity?tab=history`. Workload Identity Federation exchanges an identity provider's JWT for an Anthropic token under a federation rule, and the history records why an attempt was denied on that attempt's entry.

`match_subject_prefix` says the JWT's `sub` claim failed the rule's `subject_prefix` matcher. `workspace_id_required` says the rule spans multiple workspaces and the request named none of them.

You won't find these strings in the HTTP response. Every assertion denial returns `401 authentication_error` with the message `Authentication failed`, so the history entry is where the specific reason shows up.